An automation or AI Agent built from Claude can be inspected and changed whenever the user wants, because it remains visible in what Make calls its visual landscape. That statement comes from the Claude marketplace listing for the Make plugin, which puts it this way: "Everything stays visible in Make's visual landscape, so you can inspect and change it anytime."